**Do I pass a cron string to `sessions.create` in Python?**

*I guessed that scheduling in Claude Managed Agents was a session option. Could someone show a full working example?*

The schedule belongs to a separate object, a scheduled deployment, which creates a session on each firing. In the Python SDK, call `client.beta.deployments.create`. The feature is in beta, and the SDK sets the `managed-agents-2026-04-01` header for you.

```python
deployment = client.beta.deployments.create(
    name="Weekly compliance scan",
    agent=agent.id,
    environment_id=environment.id,
    async_tools={"type": "enabled"},
    initial_events=[
        {
            "type": "user.message",
            "content": [{"type": "text", "text": "Run the weekly compliance scan."}],
        },
    ],
    schedule={
        "type": "cron",
        "expression": "0 20 * * 5",
        "timezone": "America/New_York",
    },
)
```

Here `agent` and `environment` are objects you created earlier, and `initial_events` starts every run.